While configuring permissions for a language-tutoring app's team, a developer scans a custom role's settings in claude.ai for a line that grants read-only access to the security review screen. He expects three sibling rows for full, editing, and read-only access, and finds a different layout.

On a custom role's **Admin permissions** tab, **Owner access** is a row of its own. **Can view** and **Can manage** are not rows. They are settings inside the tab's **Security posture** row, so he needs to find that row and choose **Can view** there. Custom roles are edited on the Roles settings page under **Organization settings**, and they give access to the Security posture page only to members whose role type is **Custom**.

Organizations on a HIPAA-ready Enterprise plan do not have the **Security posture** row at all.